**Single-workspace channels use their own Claude Tag configuration**

A Slack channel that belongs to a single workspace lets Claude Tag use that channel's own configuration, including its repositories, connectors, and instructions. The notice "This channel is open to more than one Slack workspace" doesn't appear there. For work that has to stay in a channel shared across your organization's workspaces, the alternative is to add what the channel needs on the **Slack** page, whose access and settings apply in every workspace.